Web search is one of the in-session tools that Anthropic's Business Associate Agreement (BAA) covers in Claude Code (local mode) and Cowork (local mode). This holds for a Claude Enterprise organization that has applied the HIPAA configuration, the organization setting that brings those two products under the BAA. Local mode means a session on a member's own computer. Availability differs by product: Claude Code members get web search without any Owner action, while in Cowork it stays off until an Owner turns on **Web search** in **Organization settings > Capabilities**.